Nkechi administers a reseller portal. One of her corporate customers says it applied to an Anthropic enterprise program, but the portal's overview table shows a blank for that customer and for everyone else.

The table reads `programs.efs`, the standing in Enterprise Frontier Safeguards, from the Claude API's beta `BetaUserProfile`. A list of user profiles doesn't report this program. There `efs` reads `null` for every profile, so the portal has to retrieve the individual profile to read it.

On a retrieved profile, `efs` is `null` unless one of two things holds: the platform's attestation for the program is in place on the profile, or the entity it represents has applied to the program. An applicant like Nkechi's customer meets the second condition. `programs` is present when no user-profiles beta header is sent and absent under `user-profiles-2026-09-04` and earlier.